A 403 appears in Dmitri's logs when his automation tries to give a service account access to a workspace. His error handler records only the HTTP status, so he cannot tell what kind of refusal it was.

The Claude API's beta Create Service Account Workspace Member endpoint, `POST /v1/organizations/workspaces/{workspace_id}/service_accounts`, can return the error code `sandbox_egress_restricted` with HTTP status 403. That code is the value of `error.details.error_code` in the response body, so a handler that looks only at the status line never sees it. Dmitri changes his handler to parse the body and log `error.details.error_code` when it is present. He keeps his broader handling too, because this method, like any other, can also return the general HTTP errors. The endpoint requires an `org:admin` OAuth access token and does not accept Admin API keys.